At an engineering consultancy, the Claude add-in runs in a third-party platform deployment. Tomasz is told that IT will reverse a storage restore on his Windows PC tomorrow, which will take his skills out of the add-in. He looks for a cloud icon to save them and finds none.

In Claude for M365, **Save to claude.ai** isn't offered in third-party platform deployments. Tomasz has two other routes. A skill he uploaded and never changed can be added again after the undo with **Upload skill**, using its original file.

A skill that Claude drafted, or one that he edited, has no up-to-date file, so he has to copy its text before the undo. In the **Skills** menu he hovers over the skill, clicks the pencil icon, **Edit skill**, and copies what it contains. These actions are unavailable if his organization has turned off skill authoring.